Last spring a robotics startup changed the name of its motion-planning repository on GitHub, but the onboarding checklist still shows the old name. A new hire copies it from there while giving Claude access, and the call fails with status `400`.

The Claude Tag API, which is in beta and limited to Claude Enterprise organizations, answers with `repository_renamed` when an entry added to a Bundle's repository list is a renamed repository's former name. An entry counts as added when a current read doesn't show it in the same list. The message reads:

```text
an entry is a repository's former name; `details.current_names` gives the entry to send
```

There's no need to hunt through GitHub for the new name. The new hire reads `error.details.current_names` from the response, swaps the old entry for the name found there, and sends the list again.